**Equal room for non-English instructions**

So that non-English text would get the same space, a Claude Tag limit switched its unit from bytes to characters on October 5, 2026, in the Claude Code 2.1.290 release. A count shown next to the Save control on the Configure page was introduced alongside it. The limit in question, set at 8,192 characters, governs channel instructions.